**Filling in a raw request for the context editing beta**

To try an experimental Claude API feature without an SDK, a developer looks up the precise beta name in that feature's documentation and sends it with the API key, the version `2026-10-21` and the JSON content type. For context editing, whose beta name is `context-management-2025-06-27`, the request line and headers read:

```http
POST /v1/messages
Authorization: Bearer YOUR_API_KEY
anthropic-version: 2026-10-21
anthropic-beta: context-management-2025-06-27
content-type: application/json
```

The header that holds the beta name is `anthropic-beta`.